`MINECRAFT_EULA` is an environment variable in the Agent Battle workshop (anthropics/cwc-workshops) that must have the value `accept`. The workshop's `/cwc-setup` command tells Claude to show the participant https://www.minecraft.net/eula and ask whether they agree. A participant who agrees then runs this line personally:

```bash
export MINECRAFT_EULA=accept
```

Claude is instructed not to set the variable on the participant's behalf and not to assume agreement, since the user has to accept the EULA affirmatively.